**Has any consulting firm actually tested whether Claude for PowerPoint got better? I'd like to hear from somebody other than Anthropic.**

Bain & Company has, by the account of Abhirath Sharma, its Manager, TSG Product Management. His statement appeared in Anthropic's December 16, 2026 post "Advancing Claude for Microsoft 365," and it draws on internal evaluations (evals) and on feedback from consultants.

Sharma said: "In internal evals, the improvement of Claude for PowerPoint has been clear, with gains in visual craft as well as basic formatting." He added that Bain's consultants saw it too, "reporting a notable improvement in understanding layout and slides that are closer to production-ready." His wording describes slides as nearer to production-ready, which is a narrower claim than saying they are finished.